To confirm that your organization's Access Transparency log (in beta) still extends a checkpoint you saved earlier, ask the Compliance API for a consistency proof. A checkpoint is a signed commitment to all log entries up to that point, and it carries a tree size. Send the saved checkpoint's tree size as the integer `from`, which is mandatory, and optionally add the string `organization_id`. The proof links your saved checkpoint to the newest signed one. The request is `GET /v1/compliance/transparency_log/consistency?from={size}`.